# Choosing query parameters for List Files

List Files (`GET /v1/files`), part of the Claude API's beta Files API, has four optional query parameters. The right one depends on what is already known about the files.

| Situation | Parameter |
|---|---|
| The file IDs are known | `ids[]` |
| The files belong to one scope, such as a session | `scope_id` |
| The page size should differ from the default | `limit` |
| An earlier response has more results behind it | `page` |

**Known IDs call for `ids[]`.** The result is restricted to files whose `id` appears in the list. Up to 100 entries fit, counted after duplicates are removed. The answer always arrives as one page with `next_page` set to null, and `ids[]` cannot be combined with `page` or `limit`. Any ID that does not resolve to a visible file, a deleted file included, is dropped from the result silently instead of raising an error, so the response may be shorter than the request.

**A known scope calls for `scope_id`.** Given a scope ID, for example a session ID, the endpoint returns only the files associated with that scope.

**Browsing calls for `limit` and `page`.** The `limit` value is the number of items per page. It may be as low as `1` or as high as `1000`, and it is `20` when omitted. The `page` value is an opaque cursor prefixed `page_`, copied from the `next_page` field of a prior list response. A null `next_page` signals that the results are exhausted.